# Worked example: connecting a Kotlin MCP client to `server.py`

Suppose a Kotlin chatbot built on the Model Context Protocol (MCP) Kotlin SDK and the Anthropic Java SDK runs on Linux and calls its suspending function `connectToServer("server.py")`. The field `mcp` is the MCP `Client`, and `anthropic` is the client for Claude.

**Picking the launcher.** The extension is `py` and the operating system is not Windows, so the command becomes `python3 server.py`. Windows would get `python`. A `.js` path selects `node`, a `.jar` path selects `java -jar`, and anything else raises `IllegalArgumentException("Server script must be a .js, .py or .jar file")`.

**Opening the stdio transport.** The function starts the process and wraps its streams, so messages travel over standard input and output:

```kotlin
val process = ProcessBuilder(command).start()
serverProcess = process

val transport = StdioClientTransport(
    input = process.inputStream.asSource().buffered(),
    output = process.outputStream.asSink().buffered(),
)
mcp.connect(transport)
```

**Collecting tools.** Next, `mcp.listTools()` returns what the server offers. Each entry is rebuilt with the Anthropic SDK's `Tool.builder()`, receiving the MCP tool's name, its description and an input schema made with `Tool.InputSchema.builder()`. The built tool is wrapped by `ToolUnion.ofTool`, and the results fill a `List<ToolUnion>` that later accompanies requests to Claude. If one of the Python server's tools has no description, the expression `tool.description ?: ""` supplies an empty string.

**Shutting down.** Because the process was saved in `serverProcess`, the `AutoCloseable` class can stop it at the end:

```kotlin
override fun close() {
    runBlocking {
        mcp.close()
    }
    serverProcess?.destroy()
    anthropic.close()
}
```

The MCP client closes first, the Python process is destroyed second, and the Anthropic client closes last.